**Q: My memory store's name has a space and capital letters. I assume the folder in the agent's environment keeps that exact spelling?**

It didn't in Anthropic's own example. The Claude Cookbook shopping-assistant guide, published April 24, 2026, created a Claude Managed Agents memory store (a named container of text files that persists across sessions) with this Python SDK call:

```python
store = client.beta.memory_stores.create(
    name="Shopper Preferences",
    description=(
        "Personal shopping preferences for a single customer: "
        "sizes, style, budget, favorite brands, and materials to avoid."
    ),
)
```

Once attached to a session, the store named "Shopper Preferences" was mounted at `/mnt/memory/shopper-preferences` in the agent's environment: lowercase, with a hyphen where the space had been. For your own store, read `mount_path` from the `memory_store` entry in the session's `resources` to get the actual path. Memory stores are in public beta, and the API may change before general availability.